An engineering manager, Daniel, is going through his team's Claude Code slash commands and deciding which ones Claude should not be able to run programmatically. He wants criteria instead of guesswork.

The command-development skill's frontmatter reference, in the plugin-dev plugin, names three cases for `disable-model-invocation: true`, the setting that keeps the SlashCommand tool from invoking a command. The first is manual-only commands that require user judgment, such as approving a deployment to production. The second is destructive operations with irreversible effects, such as deleting all test data. The third is interactive workflows that need user input, such as a setup wizard.

Daniel's onboarding command fits the third case, so its frontmatter looks like this:

```yaml
---
description: Walk through setup wizard
disable-model-invocation: true
---
```

His approval and data-deletion commands get the same line for the first and second reasons.